The 400 message `"thinking.type.disabled" is not supported for this model` comes from the Claude API when a request to Claude Opus 5.5, Claude Opus 5.6 or Claude Sonnet 5.6 includes `budget_tokens` or `thinking: {type: "disabled"}`. Removing the `thinking` parameter clears the error. How deeply these models think is then set through `output_config.effort`. The fragment below states its default value explicitly:

```json
{"output_config": {"effort": "medium"}}
```